Ahead of a client meeting, a vice president notices that his presentation lacks a brief overview of one company under discussion, and he has room for only a single page. Bankers call that short overview a strip profile and call the presentation a pitch book. The Investment Banking plugin for Claude covers this need with a use named Strip Profile, which generates a strip profile of a company.

On the plugin's Claude marketplace listing, the example prompt reads: "Generate a one-page strip profile for Target Corp for our pitch book". "Target Corp" is a placeholder there, so he swaps in the name of the company he is presenting. The rest of the prompt already states the two things he cares about, namely the one-page length and the pitch book as the place where the profile will appear.